**First time setting up project rules in Claude Code. Where do the files go, and do they all have to sit in one flat folder?**

Put markdown files in your project's `.claude/rules/` directory. Give each file one topic and a name that describes it, such as `testing.md` or `api-design.md`.

A flat folder isn't required. Claude Code discovers all `.md` files recursively, so you can group rules into subdirectories like `frontend/` or `backend/`:

```text
your-project/
└── .claude/
    ├── CLAUDE.md
    └── rules/
        ├── testing.md
        ├── frontend/
        └── backend/
            └── api-design.md
```

In this layout, `testing.md` and the nested `api-design.md` are both found.